A genealogy site transcribes notes about family records with Claude Haiku 3.5. Its developer finds a short list of changes specific to older Haiku models and assumes that list is the entire job of moving to Claude Haiku 5.5.

That list is only the second of two stages for Messages API code coming from Claude Haiku 3.5 or Claude Haiku 3. Stage one is everything a Claude Haiku 4.5 migration requires. It includes recounting tokens, accounting for adaptive thinking being on unless disabled, removing `temperature`, `top_p` and `top_k`, ending `messages` with a user turn instead of an assistant prefill, and leaving earlier turns unchanged.

Stage two adds five areas: the model ID (`claude-haiku-5-5` on the Claude API), tool versions for code execution and the text editor, the stop reasons `refusal` and `model_context_window_exceeded`, trailing newlines in tool call strings, and a prompt review.